**I build against Anthropic's API rather than using the chat apps. Which endpoint do I need for skills?**

On the Claude Developer Platform, which is the API, skills are used via the `/v1/skills` endpoint. Skills are a way to teach Claude repeatable workflows tailored to how you work. Anthropic named this endpoint in the getting-started steps of its December 18, 2025 skills announcement, alongside separate routes for other products: Settings > Capabilities > Skills in the Claude apps, and the plugin directory or your own repository in Claude Code.